**Q: Curious about crashes. When a Claude Code background session dies and gets restarted, does it know? And does it just pick up whatever it was in the middle of, even hours later?**

Claude Code v2.1.211 addressed both points. A background session restarted after a crash was told that it had been restarted.

That release also put an age limit on resuming interrupted work for sessions backgrounded with the `←` key or the `/background` command. Once restarted, such a session didn't resume an interrupted response older than about an hour. Background sessions are full Claude Code conversations that run without a terminal attached, and you can follow them in agent view (`claude agents`), which is in research preview.